# Keeping an unsandboxed AWS helper away from writable folders

Folders where sandboxed commands may write are the wrong home for a program that Claude Code runs without its sandbox. On the host of a Claude Desktop SSH remote session on Amazon Bedrock, those include the session's own folder, each folder listed in `allowedWorkspaceFolders`, and any other location the sandbox leaves writable. The minimum is to avoid all of them and prevent changes by other users, and a location that even the user can't write to is safest. The program in question is the one an AWS profile names as its `credential_process`.